`voice-profile.md`, the shared file that holds the owner's writing voice in Anthropic's Small Business plugin, opens with an instruction to Claude: "Read this file before writing on the owner's behalf." If a profile already exists in the file, Claude is told to use it. The file gives two reasons against rebuilding the profile on every run: doing so wastes the owner's time, and it makes the voice drift between skills, which owners notice immediately.